The hardest cognitive demand in a standard is not the element to drop for students working below level; it is what they most need to meet, with scaffolds in place. For that reason a differentiated social studies lesson keeps the original standard, and all of its elements, at the below, at and above levels alike. Anthropic's `k12-lesson-differentiation` skill states this as R2 (standard scope preservation) in `references/social_studies.md`.